**Spotting configuration surprises when a gateway boots**

Farid inherited a Claude apps gateway, the service that applies his company's policies and passes requests to upstream providers. He wants to learn which parts of the configuration may misbehave before users report it.

The gateway's start-up output is the place to look. Claude Code 2.1.319 (November 6, 2026) added warnings for:

- upstreams that mix AWS GovCloud with other upstreams;
- base URL variables in the gateway's environment;
- a case where one policy lists a custom model id by name and another policy's `availableModels` also allows it;
- policies with no `desktopHome` that rely on `coworkTabEnabled: false` or `chatSessionRetentionDays`, a warning added ahead of Claude Desktop's November 10 change.

Farid starts the gateway on 2.1.319 or later, reads the warnings and compares each one with his upstreams, environment and policies.